**Recording environment needs, licensing and authorship in a skill**

When a Claude skill depends on a particular product, system packages or network access, those needs fit in 1-500 characters under `compatibility`. An open-source release names its terms, often MIT or Apache-2.0, under `license`. Authorship, version number and the related MCP server, or any other custom key-value pairs, go under `metadata`:

```yaml
metadata:
  author: ProjectHub
  version: 1.0.0
  mcp-server: projecthub
```

Anthropic's guide to building skills for Claude lists all three as optional fields of the YAML frontmatter in SKILL.md.